Requests to `/v1/environments`, `/v1/agents` and `/v1/sessions` are the ones governed by the data handling status of Claude Managed Agents (beta). Part of that status extends to all sub-features without exception, so an agent placed on a cron schedule through a scheduled deployment inherits it. The status in question is that Managed Agents is not eligible for HIPAA.